**Session and API variables in the `checkout` hook**

The `checkout` lifecycle hook, which replaces clone and fetch on a Claude Code self-hosted runner (public beta, Team and Enterprise plans), gets these session variables:

- `CLAUDE_RUNNER_SESSION_ID`: the tagged `session_...` ID, for logging and correlation.
- `CLAUDE_RUNNER_SESSION_UUID`: that ID in canonical UUID form.
- `CLAUDE_RUNNER_API_BASE_URL`: the Anthropic API base URL for session-scoped calls.
- `CLAUDE_CODE_SESSION_ACCESS_TOKEN`: the token for those calls.

Behind a self-hosted Agent Proxy, verifying the token, or sending it anywhere except a git fetch from Anthropic-managed git, requires the runner to register directly.